An operations manager is reading through a presentation connector's tools before recommending it to his team. One tool refers to shared notes, and he wonders who writes them. Could any user add to that material?

The connector is Beautiful.ai MCP, which builds and edits presentations in the chat with Claude, and the tool he noticed is `list_shared_knowledge_notes`. Its Claude marketplace listing speaks to authorship directly: "The connector's shared knowledge base is written only by Beautiful.ai staff admins and curated by our team." According to the listing, then, writing is restricted to Beautiful.ai staff admins, and the content is curated. Going by that statement, ordinary users such as his teammates are not authors of the shared knowledge base.